`web_fetch` calls in a Claude Managed Agents session behaved in their own way when an organization admin turned web fetch off on the **Capabilities** page of the Claude Console, a control added on October 20, 2026. Each such call returned an error result to the agent. The Messages API handled the same setting more strictly: a request that included the web fetch tool failed with a 400 error.